A transaction lead facing a tight signing date asks whether the software's results on auto-renewal clauses can go straight into the report, with nobody rereading the contracts.

The ai-tool-handoff skill in Anthropic's corporate-legal plugin has a trust level for that, called "use as-is". Under it, output from a bulk-review tool such as Luminance or Kira is ingested directly into the diligence findings. It comes with a condition: it applies only if `~/.claude/plugins/config/claude-for-legal/corporate-legal/CLAUDE.md` specifies this level, and the skill describes that as rare. The skill does not decide the trust level itself, since the level is set at cold-start based on the team's experience with the tool. If the file names spot-check or full review of flagged documents, that level of checking applies to the lead's batch.